# Four Shared Patterns in the Zoom Video SDK Windows Samples

The Zoom plugin's reference on the Zoom Video SDK Windows samples (in the `anthropics/knowledge-work-plugins` repository) identifies four patterns common across the sample applications: initialization, delegate registration, audio connection and the message loop.

## Initialization

According to the reference, all samples start the SDK in the same way. They create the SDK object, set the domain and the memory mode for raw video data on a parameters object, and pass that object to `initialize`:

```cpp
IZoomVideoSDK* sdk = CreateZoomVideoSDKObj();
ZoomVideoSDKInitParams params;
params.domain = L"https://zoom.us";
params.videoRawDataMemoryMode = ZoomVideoSDKRawDataMemoryModeHeap;
sdk->initialize(params);
```

## Delegate registration

A delegate is the listener object that implements the SDK's callbacks. The reference's rule is "Always register before joining", so `addListener` precedes `joinSession`:

```cpp
sdk->addListener(new MyDelegate());
sdk->joinSession(context);
```

## Audio connection

Audio is connected in a callback and not during the join itself. The join configuration switches the audio connection off, and the `onSessionJoin()` override starts audio:

```cpp
context.audioOption.connect = false;  // Join config

void onSessionJoin() override {
    sdk->getAudioHelper()->startAudio();  // Connect here
}
```

## Message loop

All samples, the reference states, include a Windows message loop. The outer loop continues until `g_exit` is set. On each pass, an inner loop retrieves messages with `PeekMessage` and hands each one to `TranslateMessage` and `DispatchMessage`, after which the program calls `Sleep(10)`:

```cpp
while (!g_exit) {
    MSG msg;
    while (PeekMessage(&msg, NULL, 0, 0, PM_REMOVE)) {
        TranslateMessage(&msg);
        DispatchMessage(&msg);
    }
    Sleep(10);
}
```